**Archiving and deleting sessions in Claude Managed Agents**

Archive and delete are the two ways to retire a Claude Managed Agents session, and neither works on a session that is `running`. Archiving preserves the history and blocks new events. Deleting removes the session record, its events and its sandbox. Several things survive deletion: memory stores, vaults, skills, environments, agents and files that you uploaded. Files that the session itself produced are scoped to it and are deleted with it, so download what you need beforehand.